**Our team has four or five Cowork skills that different people built. What's the efficient way to get them to everybody at once?**

Bundle them into a plugin. In Claude Cowork, bundling skills into a plugin is the way to scale them efficiently across a whole team, and the plugin is then the thing you distribute.

Be selective about what goes in. Skills often begin as one person's way of working, so the good candidates are the ones that have earned their place: they have been run through evals, and they hold up on more than one person's use cases. A practical start is to pick the two or three skills you and your immediate teammates rely on most and check them against those two tests.